A freelancer moves the road trip planner quickstart from anthropics/claude-quickstarts off her laptop to a shared test server, and she also plans to add an endpoint. Both steps run into `src/proxy.ts`, which gates every `/api/*` route with two checks. The request's `Host` must be loopback or listed in `ALLOWED_HOSTS`, and its `Origin` must match `Host`. On the test server, that means its hostname has to appear in `ALLOWED_HOSTS` for the API routes to accept requests. The gate exists because these routes spend the server's credentials and the app has no login. For her new endpoint, the project's CLAUDE.md gives the rule: put it under `/api/` so that it stays behind the proxy's checks.